**My cloud firewall already limits outbound traffic. Can I skip rules on the VM itself?**

*The VMs run self-hosted Claude Code runners directly, behind the Agent Proxy (public beta).*

Don't skip them. A cloud's firewall can leave the cloud's own DNS resolver and metadata server open. Apply the runner egress rule, which allows the runner's user to reach only the proxy's address and port, on the VM with nftables. It serves as a second layer behind the network firewall, or as the only layer where no network firewall exists.

The VM needs a few kernel changes alongside it:

* Block the `smc` and `rxrpc` kernel modules.
* Turn off Multipath TCP.
* Turn off the kernel's own DNS lookups.